**Q: So a chatbot that talks with people normally lands in the limited-risk tier when I classify it with ai-governance-legal's `/ai-inventory`, right?**

Right, provided it hasn't matched an earlier check. The skill tests EU AI Act categories in order, and limited risk comes fourth, after Article 5 prohibited practices, Annex III high-risk areas and GPAI (general-purpose AI). It places chatbots interacting with natural persons in the limited-risk tier, along with deepfakes, and with emotion recognition and biometric categorization systems outside Article 5 scope. Transparency obligations apply in that tier. The fifth and last category is minimal risk, which takes everything that matched none of the earlier categories.